`200` and `202` are the two `status` values that mark a successful test of a Claude Enterprise MCP tunnel. The test is a tool call: a member signs in to the tunnel's connector in claude.ai and asks Claude to use one of its tools. The stack's proxy, `mcp-proxy`, logs a `request completed` line in which `status` is the MCP server's response. If the connector's line carries either value and is from the time of that call, the tunnel works. Any other status for the call does not count as a pass.